**Q: Am I right that a Claude Code mod can strip secrets out of tool output before Claude sees it?**

Yes. Redacting secrets from tool output before Claude reads it is one of the things Anthropic says a mod can do with a single function. A mod is a small TypeScript function that hooks into an event Claude Code emits. Anthropic lists three other single-function capabilities alongside redaction. A mod can rewrite a prompt before it reaches the model. It can block a tool call, rewrite it, or retry it. It can also answer a permission request by approving or denying it.